**Same Claude Platform MCP tunnel config and token: connects from home, fails from the office network. What's different?**

Suspect the office firewall. MCP tunnels on Claude Platform (research preview) rely on an outbound connection from cloudflared to the tunnel edge, and a firewall that blocks outbound TCP/UDP on port 7844 is a common reason that connection fails. Read the cloudflared logs first, as with any tunnel that won't connect, then ask whoever manages the network whether outbound port 7844 to the tunnel edge is open for TCP and UDP. If it is, recheck `TUNNEL_TOKEN` on the office machine, since a missing, expired or miscopied token is the other common cause.